**Anthropic SDK for Python**

The Anthropic SDK for Python is a library that provides access to the Claude API from Python applications. An SDK, or software development kit, packages the code that a program needs to call a service. With this one installed, Python code creates an `Anthropic` client and sends requests to Claude through methods such as `client.messages.create()`. It is distributed on PyPI under the name `anthropic` and runs on Python 3.10 or later.